Claude Managed Agents was compared with a standard prompting loop in Anthropic's internal testing around structured file generation. Anthropic reported in its April 8, 2026 announcement that Managed Agents improved outcome task success by up to 10 points in that testing. The largest gains came on the hardest problems. The figure is an upper bound from Anthropic's own tests and applies to structured file generation.